Switching an existing Claude API prompt cache marker to a 1-hour time to live is an addition, with nothing replaced. Ruby code keeps `type: "ephemeral"` exactly as it was and writes one more pair beside it in the `cache_control` hash. The new key is `ttl`, and the value for one hour is `"1h"`.

```ruby
message = client.messages.create(
  model: :"claude-opus-5-6",
  max_tokens: 16000,
  system_: [
    { type: "text", text: handbook, cache_control: { type: "ephemeral", ttl: "1h" } }
  ],
  messages: [{ role: "user", content: "Which chapter covers onboarding?" }]
)
```